**Q: We're on Claude Platform on AWS. Do vault deletes still go to api.anthropic.com?**

No, they use a regional AWS host. Send `DELETE` to `https://aws-external-anthropic.$AWS_REGION.api.aws/v1/vaults/$VAULT_ID`. The beta Delete a Vault request there carries `anthropic-version: 2026-10-21`, `anthropic-beta: managed-agents-2026-04-01` and your workspace in `anthropic-workspace-id`, and it is signed with AWS SigV4:

```bash
curl https://aws-external-anthropic.$AWS_REGION.api.aws/v1/vaults/$VAULT_ID \
    -X DELETE \
    -H 'anthropic-version: 2026-10-21' \
    -H 'anthropic-beta: managed-agents-2026-04-01' \
    --aws-sigv4 "aws:amz:$AWS_REGION:aws-external-anthropic" \
    --user "$AWS_ACCESS_KEY_ID:$AWS_SECRET_ACCESS_KEY" \
    -H "x-amz-security-token: $AWS_SESSION_TOKEN" \
    -H "anthropic-workspace-id: $ANTHROPIC_AWS_WORKSPACE_ID"
```

`$VAULT_ID` is the `vlt_...` identifier of the vault to delete.